**Does hiding the reasoning save money on Claude Opus 5.6?**

No. Claude Opus 5.6 returns empty `thinking` blocks by default in the Messages API, yet the tokens it spent on thinking are still billed as output tokens. Whether the text comes back has no bearing on that. A team that wants to pay for fewer thinking tokens has to reduce the thinking itself, which means picking a lower effort level, such as `low` in place of the default `medium`. The level goes in `output_config.effort`.